Deciding which organizations to cover comes before creating a claude.ai key for the Compliance API, because access is set at the moment of creation. The default coverage is one organization, and creating the key at admin.claude.com is the exception. This applies to the Compliance Access Key, which a primary owner or organization owner creates in claude.ai. An organization admin in the Claude Console goes to `platform.claude.com/keys/admin-keys` for the other type, the Console Admin API key.